When a bootstrap server sends Claude Desktop on 3P certain Vertex settings and they do not apply yet, the app may be waiting for the user's approval. Approval is skipped if machine-scoped device management set that server's address, and `trustBootstrapDelivery` can override the default behavior. Nothing has to be approved for settings that come from the Enterprise Admin Console, an MDM profile or the local configuration file. Keys that behave this way are marked "consent required", and they include `inferenceVertexWorkforceOidc`, `inferenceVertexWorkforceAudience`, `inferenceVertexWorkforceUserProject`, `inferenceVertexOAuthClientId` and `inferenceVertexBaseUrl`.